The build-mcpb skill, part of the mcp-server-dev plugin, advises against choosing MCPB (a local MCP server packaged with its runtime) for a server whose only job is calling a cloud API. It calls such a project "a remote server wearing an MCPB costume." In the skill's view, running it locally gives the user nothing, while the developer takes on a local-security burden for no reason.